To test a quiz-night scoring app offline, a developer is writing a fake server that imitates Claude's streamed reasoning. The first draft sends only text fragments, so the tests never notice when the app loses the encrypted part.

A faithful fake follows the Claude API's sequence for a thinking block: an opening event with empty fields, `thinking_delta` events, exactly one `signature_delta`, then a close. With `display: "summarized"`:

```sse
event: content_block_start
data: {"type":"content_block_start","index":0,"content_block":{"type":"thinking","thinking":"","signature":""}}

event: content_block_delta
data: {"type":"content_block_delta","index":0,"delta":{"type":"thinking_delta","thinking":"Total each team's rounds."}}

event: content_block_delta
data: {"type":"content_block_delta","index":0,"delta":{"type":"signature_delta","signature":"EqQBCgIYAhIM1gbcDa9GJwZA2b..."}}

event: content_block_stop
data: {"type":"content_block_stop","index":0}
```

The `signature` is the encrypted full thinking, which the API uses to verify the block and restore the reasoning later. A test can assert that it survives into the saved history. In the app itself, building the final message with the SDK's helper keeps each block's signature.